An LLM gateway may insist that every incoming request carry a header identifying a tenant or guiding routing. Claude Code can attach such additional HTTP headers to all of its API requests. The administrator turns this on by adding `ANTHROPIC_CUSTOM_HEADERS` to the variables distributed to developers, next to the gateway address and the credential.